A backend developer at an online school generated a Zoom client from the published API description and now spends his week writing code around it: managing tokens, walking through results page by page, and dealing with requests that hit rate limits. He asks whether that work was avoidable.

According to the OpenAPI reference in the partner-built Zoom plugin for Claude (anthropics/knowledge-work-plugins), those three jobs are exactly what is manual when using Zoom's OpenAPI specs: auth handling, pagination and rate limiting. The same comparison lists what Zoom Rivet, Zoom's official API client library, provides for each. Auth is handled through automatic token management, pagination has built-in helpers, and rate limiting has built-in retry logic. The reference says Zoom recommends Rivet in place of the outdated specs. Switching starts with installing the package:

```bash
npm install @zoom/rivet
```